A university lab's research computing administrator is tidying up after a finished project. The project's Claude API workspace is still named on the lab's tracing export, and she wants to take off that one entry while keeping the export itself.

That export is a telemetry destination, meaning an OpenTelemetry destination registered for the organization, and the entry sits on its workspace list, which `include` and `exclude` destinations have. The beta Claude API endpoint Remove a Telemetry Destination Workspace removes one workspace from that list:

```
DELETE /v1/organizations/telemetry_destinations/{destination_id}/workspaces/{workspace_id}
```

She supplies the destination's identifier and the finished project's workspace identifier in the path. The full path matters, because a shorter one does much more. This request deletes the destination and its workspace list together:

```
DELETE /v1/organizations/telemetry_destinations/{destination_id}
```